**`Error: claude native binary not installed.` in a Claude Code background service failure**

When Claude Code's error `background service exited before it became reachable` quotes `Error: claude native binary not installed.`, the cause is an npm install that was replacing the Claude Code binary at that moment. The background service, which hosts background sessions, ran npm's placeholder rather than the real binary. Wait until the install finishes and retry. Should the same line keep appearing while no install is running, complete the npm install.